A user of the TRES Finance plugin for Claude Code might ask "how many transactions would this rule catch" or "what would this rollup rule actually match". Another might say "validate my rollup rule", "review this rollup rule", "preview the rollup impact" or "check my pending rollup rules". Requests like these concern the effect or validity of a rollup rule, a filter set that claims sub-transactions in TRES Finance. The skill intended to respond to them is `tres-rollup-review`.